**Why secrets stay out of these sandboxes**

Keeping secrets out of a sandbox's environment variables and files is the advice for this design, because egress credential injection is not wired up yet. No dispatcher step attaches a provider from a secret store to each sandbox, and no signed ceiling states which credential may bind to which host, so bindings do not fall under the proof. It is also unconfirmed whether OpenShell's solver, `openshell-prover`, models `credential_binding`, and any rule using that field counts as unproved. These limits belong to openshell-policy, the NVIDIA OpenShell reference for Claude Managed Agents in claude-quickstarts.